**Threat evidence and response: a comparison**

Michael Moore, Anthropic's Cybersecurity Lead, supports his December 18, 2026 article "Seven security projects for defenders to start now" with findings about how attackers operate. Two come from Mandiant, and each leads to a specific recommendation.

| | Network devices | Recovery and control systems |
|---|---|---|
| Mandiant's finding | Attackers deliberately target edge and core network devices, such as VPNs and routers | Ransomware operators actively target backup infrastructure, identity services and virtualization management planes |
| Point Moore draws | These devices typically lack endpoint detection and response (EDR) telemetry | Attackers also understand that reach and recovery time are what defenders try to limit |
| Recommendation | Bring their logs into one pipeline with logs from hypervisors, SaaS applications, build systems and your own AI agents | Keep immutable backups in a separate administrative domain, use credentials that don't depend on the production directory, and test full restores on a schedule |
| Project | Build observability that agents can use | Design infrastructure for resilience and flexibility |

The first finding concerns what defenders can see, and the second concerns what they rely on to recover. Moore adds a warning that applies the second concern to the first: logs can themselves be compromised or altered. Observability infrastructure should be protected at least as strongly as the organization's most critical systems, and teams need backup plans for the case where it is compromised or becomes untrustworthy.

A third piece of evidence comes from Anthropic itself and concerns speed. Its September threat intelligence report described an intrusion that took roughly three hours to go from a single stolen developer token to full administrative control of a cloud environment.